**One tool per task, not one per endpoint**

Priya's company has an internal API for meeting rooms with four endpoints, and she wants colleagues to book rooms by asking Claude. Her first sketch copies each endpoint into its own function. A request like "Find a room for six people at 10 a.m." would then cost Claude two tool calls.

An MCP server, a program that gives Claude tools to call, fits her goal, but its tools should follow the tasks people ask for. Each tool then calls every endpoint its task needs. Priya's staff have two tasks, so two tools are enough. `find_available_rooms` calls both `GET /rooms` and `GET /bookings?day=`, and `book_room` calls `POST /bookings`. The fourth endpoint, `DELETE /bookings/{id}`, gets no tool, because neither finding nor booking a room needs it.